Signing in to other apps with Claude is available to users on Claude Team plans, who can sign in with their Claude account on the other app's site. The feature is in beta. Team plan owners can't switch it off, and they can't restrict it to a chosen set of apps.